A script at an online-course company downloads the whole activity history from Claude Platform on AWS and discards everything except the entries about Anthropic staff viewing data. The developer tried narrowing the request with literal square brackets in the URL, and the signature stopped matching.

The Compliance API Activity Feed accepts an optional filter that returns only Access Transparency events, the `anthropic_access` records of such views. It goes in the query string, with the brackets percent-encoded:

```
GET https://aws-external-anthropic.{region}.api.aws/v1/compliance/activities?activity_types%5B%5D=anthropic_access
anthropic-version: 2023-06-01
```

Here `{region}` is the region of one of the company's workspaces. Requests on Claude Platform on AWS are signed with AWS credentials, and the brackets must stay encoded as `%5B%5D` or the signature won't match. With the filter in place, the script's own discarding step is unnecessary.